Samir's team, all on Mac and Linux machines, has dropped Opus 4.6 from a project, but people keep selecting it out of habit. A Claude Code PreModelSwitch command hook (v2.1.251 or later) runs before a requested model switch and can refuse it. The command pulls `to_model`, the destination model ID, from the JSON input with `jq`, writes a reason to stderr, and exits with code 2:

```json
{
  "hooks": {
    "PreModelSwitch": [
      {
        "matcher": "claude-opus-4-6",
        "hooks": [
          {
            "type": "command",
            "command": "TO_MODEL=$(jq -er '.to_model // \"\"') || { echo \"Blocked: can't read hook input\" >&2; exit 2; }; case \"$TO_MODEL\" in *opus-4-6*) echo 'Opus 4.6 is retired for this project. Use a newer model.' >&2; exit 2;; esac"
          }
        ]
      }
    ]
  }
}
```

Unreadable input also blocks the switch. Changes Claude Code makes itself, such as an automatic fallback, don't pass through this hook.